Data freshness in the Claude Enterprise Analytics API, which reports engagement, adoption, and cost for Claude Enterprise organizations, follows two separate models. Engagement and adoption endpoints (user activity, summaries, projects, skills, and connectors) typically run 1 day behind. Cost and usage endpoints move faster: their data is typically available within 4 hours of the underlying usage, although it might take up to 24 hours. Under either model, the API has data only for dates on or after January 1, 2026.